An amateur running coach plots one athlete's weekly mileage and notices a small box in the corner that repeats the word "mileage" next to a colored line. Next month he plans to compare three athletes on one chart and wonders when that box is worth keeping.

That box is a legend, the key that matches colors to data series. The graphing skill in the claude-tag-data-viz plugin, in the GitHub repository anthropics/claude-tag-plugins, calls for a legend only when a chart has more than one series. Its reasoning is that "A single series is named by the title." Following this default, Claude leaves the legend off the one-athlete chart and lets the title say what the line shows. The three-athlete chart has three series, so it gets a legend.